**I asked the browser-use-demo to search Google and got stuck at a CAPTCHA. Did I misconfigure something?**

Probably not, because this is a known limitation. The README for the `browser-use-demo` quickstart, in Anthropic's `claude-quickstarts` repository, notes that the demo's current Playwright implementation hits CAPTCHAs when searching Google.com. Its recommended way around the problem is to specify the website in your prompt. In place of a Google search, tell Claude to navigate to a particular site, for example Anthropic.com, and search for what you want there. One of the README's sample prompts follows this form: "Navigate to github.com and search for 'playwright'".